A help-desk chatbot vendor on Claude Platform on AWS splits review of flagged messages between two groups. Shift coordinators only watch the queue, while senior reviewers read the conversations and settle each case.

The IAM actions of the Safety Cases API, which is used to review messages flagged by automated safety monitoring, allow this split. Access to the prompts and responses of a flagged message comes from one action only, `RevealAccountComplianceReviewItem` (`GET /v1/compliance/review/items/{id}`). Coordinators can hold `RevealAccountComplianceReviewCases` and `RevealAccountComplianceReviewNotices` without being authorized to read message content.

Senior reviewers get the item action plus `RespondToAccountComplianceReviewCase` (`POST /v1/compliance/review/cases/{id}/respond`). Responding to a Safety Case closes it, so that action suits the people who make the final call. Each action carries the `aws-external-anthropic` prefix and uses `Resource: "*"`.